**Q: Our product already ships a public CLI and a public API. I was told every Claude plugin has to have an MCP server behind it. Do we really need to build and host one?**

That's a misconception. An MCP connector, the piece that links Claude to a server you host, isn't mandatory in a Claude plugin. If your public API or CLI is something Claude can use directly, you can leave the connector out entirely. The plugin then relies on skills, which are the part of a plugin that teaches Claude your workflows, and those skills teach Claude to work with the API or CLI. A plugin containing only skills is a complete plugin.